**How large and how many files fit in one Claude chat**

Twenty files is the most a single Claude chat takes, and each of them can be as large as 500MB. A person in an Enterprise organization might hit a much smaller ceiling, though: where the organization checks file uploads, the maximum for one file may drop to 30MB or below. A 100MB file is within the standard chat upload limit but may exceed that Enterprise limit.